Saving a plot that Claude produced with the code execution tool requires its name and its content, and both can be looked up from the file ID reported in the tool result. With the Claude API's Python SDK, one call reads the metadata, another downloads the content, and `write_to_file` stores it under the filename. The lookups go through the Files API, exposed as `client.files`. This loop assumes `file_ids` holds the collected IDs:

```python
client = Anthropic()

for file_id in file_ids:
    file_metadata = client.files.retrieve_metadata(file_id)
    file_content = client.files.download(file_id)
    file_content.write_to_file(file_metadata.filename)
    print(f"Downloaded: {file_metadata.filename}")
```